An operations lead at an NFT marketplace has a spreadsheet of 350 wallets to bring into Tres Finance. On smaller uploads she saw yellow warnings beside wallets that Tres already held, and she wants to know whether to expect them again.

The size of her batch changes the procedure. The tres-wallets-upload skill in the TRES Finance plugin for Claude Code normally lists the existing-wallet check, an API call that looks for wallets already in Tres, among its mandatory steps. For batches of more than 200 wallets, however, the skill tells Claude to skip the existing-wallet API check and show an informational note.

With 350 rows she is over that threshold, so the check is skipped and she gets the note. The exception applies only above 200 wallets; a batch of exactly 200 does not trigger it.